# Internal email: what the restriction on Larkfield Studio's Claude Platform user profile means

**To:** Account management
**Subject:** One customer restricted, what we can and can't say

Hi all,

Anthropic has opened an enforcement action on the Claude Platform user profile that we created for Larkfield Studio. A user profile identifies one end customer on our Claude API requests, and an enforcement action is either a restriction or a ban on it. Here are answers to this morning's questions.

**Is our whole product at risk?** The action attaches to this one profile. While it is open, Anthropic can refuse some or all inference requests carrying Larkfield's profile ID. Requests for our other customers aren't affected.

**Is Larkfield banned?** No, the action's `type` is `restriction`. That limits how Anthropic serves them until it ends, which explains why some of their requests still succeed. A ban would be different: Anthropic would have stopped serving them where the ban applies, with no plan to resume there, no end date, and no way for them to clear it.

**Should we switch them off?** We don't need to. The action's `expires_at` field holds a timestamp, the moment when it ends by itself. When a restriction has an end date, we can continue serving the customer, and it might cover only some models. Had `expires_at` been `null`, the action would have no end date.

**What if they want a specific refusal looked into?** Send engineering the details. When we ask Anthropic about a refused request, we include two identifiers: the request ID and Larkfield's `uprof_` user profile ID.

Thanks,
Platform team